**Troubleshooting: Claude can't find a Microsoft 365 document that exists**

**Symptom.** With the Microsoft 365 connector active, Claude reports that it can't find a file you know is there.

**Checks, in order**

1. Open the document directly in Microsoft 365. The connector mirrors your permissions, so Claude reaches only what you can already see. If a SharePoint site is closed to you, it is closed to Claude, and the same goes for a private Teams channel you aren't a member of.
2. Confirm the location. The file must be in SharePoint or OneDrive, not stored locally on your machine.
3. Consider its age. Recently uploaded files may take time to become searchable.
4. With a work or school account, look at two more things. On Enterprise plans, your organization may block the document's Microsoft Purview sensitivity label in Claude, which can leave the document out of search results even though you can open it in Microsoft 365. It can also help to name the SharePoint site or library in your prompt.
5. Search by the exact file name, or by unique keywords from the document.
6. If SharePoint's own search finds the file and Claude doesn't, take the problem to your Microsoft 365 admin.

**A related symptom with a different cause.** Sometimes Claude lists the file but fails to open it, with an error of this form:

```
mime type '...' is not allowed
```

Here the search worked, and the format is the obstacle. Files in formats that the connector doesn't support still appear in search results because they are ordinary files in your libraries, but Claude can't read them.